When Anthropic stops sending governed requests to an AI security server and the organization's failure handling setting (block, or proceed uninspected) starts deciding every request, enforcement of Inference hooks has been suspended. In this Claude Enterprise feature, that state follows a sustained run of webhook failures, meaning exchanges that yield no valid allow or deny verdict, where the failures are attributable to the server. The mechanism responsible is the circuit breaker.